Other users can likely read Entra extension attributes, so a collector credential in `otlp_headers` should reach the Claude for M365 add-in through a bootstrap endpoint and stay out of ID token claims. Claims remain an option for OTLP keys such as `otlp_endpoint` in direct-provider deployments (Amazon Bedrock, Google Cloud Vertex AI, Microsoft Foundry, or a gateway) of the Excel, PowerPoint, Word, and Outlook add-ins. That channel is available when sign-in uses the organization's own Entra app registration and `entra_sso=1` is set.